**Q: Two API calls, one weather lookup, thinking enabled. Is the reasoning from call one billed on call two as well?**

Yes, as input. On the Claude API, a tool loop is a single assistant turn, and a user message carrying a tool result continues it:

```text
User:      What's the weather in Paris?
Assistant: [thinking] [tool_use: get_weather]
User:      [tool_result: 20°C, sunny]
Assistant: [thinking] [text: It's 20°C and sunny in Paris.]
```

The first `thinking` block, which holds Claude's reasoning before the `get_weather` call, remains in the context for the second request and is charged as input there. A third or fourth request in the turn would carry it too. The rule is the same on every model, whether you run Claude Opus 5.6, Claude Sonnet 5.5 or Claude Fable 5.2.